Oskar distributes a Claude Code plugin for a coding bootcamp. His README begs students to switch to the tutoring voice by hand, and half of them forget.

Plugins can ship output styles, which are Markdown instruction files that set Claude's role and tone, in an `output-styles/` directory. The frontmatter field `force-for-plugin` removes the manual step:

```markdown
---
name: Tutor
force-for-plugin: true
keep-coding-instructions: true
---

Explain each step as a patient tutor would.
```

With the value `true`, Claude Code applies the style automatically whenever the plugin is enabled. The default is `false`, and the field is for plugin output styles only.

Oskar should tell students two things. The forced style overrides their own `outputStyle` setting. And if several enabled plugins set this field, Claude Code uses the first one loaded, which may not be his.